**Keeping agents from removing stored memories**

*Go SDK, self-hosted Claude Managed Agents. Agents should add and update memories but never remove them from the store. Possible?*

Yes. Set the `EnvironmentWorker` option `MemorySyncDeletions` (Python: `memory_sync_deletions`; TypeScript: `memorySyncDeletions`) to `environments.MemorySyncDeletionsDisabled`. The option, part of the beta, decides whether a locally deleted file is also deleted from the memory store. Uploads and downloads are unaffected.

- `"enabled"` (`environments.MemorySyncDeletionsEnabled`), the default, deletes the memory once a later sync confirms the file is still gone.
- `"log_only"` (`environments.MemorySyncDeletionsLogOnly`) runs the same checks and only logs what it would have deleted, which is useful before you trust the enabled mode.
- `"disabled"` (`environments.MemorySyncDeletionsDisabled`) never deletes from the store.